Nobody at a seed supplier remembers exactly what Claude's Slack setup contains, since the person who configured it has left. The new developer intends to write a minimal Terraform file, add `ignore_changes` as a safety net, and read the plan to learn what is stored.

Neither step protects the values. For Claude Tag resources (beta, Claude Enterprise organizations only), the plan warns that the apply clears settings but doesn't list what they hold. `ignore_changes` has no effect on the first apply.

That first apply always clears omitted settings on `anthropic_beta_claude_tag_slack_workspace`. On `anthropic_beta_claude_tag_slack_channel`, it clears them if the channel is already set up. The settings at stake are `enabled`, `instructions`, `model`, `environment_id` and `guest_policy`, and cleared values can't be recovered.

The developer should import each existing channel or workspace into Terraform before the first apply. Importing is the way to see the stored values and keep them.